Hand transcription of results, spreadsheet aggregation of data and line-by-line checking of analyses remain common among researchers, whether they work at universities or biopharma companies, according to Anthropic's case study on Benchling. Capturing and aggregating data takes up to 25% of scientists' time. That estimate comes from Ashu Singhal, who co-founded Benchling, an R&D platform for biotech.